A refugee support agency has just lost its junior fundraiser. Priya, who manages the office, must fill the position. In past hires, she put her effort into recruiting and then improvised the newcomer's early weeks. This time she wants help thinking about the whole stretch.

"Hire and onboard a new team member with Claude" on Claude Academy is the example to study. It follows an operations manager who has an open seat for a development associate, and its span runs from the open role to the first 90 days. That range takes in both hiring and onboarding, so it includes the part that Priya used to leave to chance. The example sits in the Claude for nonprofits collection, among the items under "See Claude for Nonprofits in action".